**More interim news, but Claude's last reply was thrown away**

A training job reports epoch 3 while still running, and the application has just discarded a truncated reply from Claude. The last `user` message can take only one result for that call. Suppose it already reports epoch 2: overwriting would erase that output, so the replacement covers epochs 2 and 3 and carries the newer result's `status`. Suppose instead it holds only the initial acknowledgement that the call started: nothing changes, and epoch 3 isn't sent yet. In Claude API async tools, the epoch 2 block is a progress update and the acknowledgement is the first running result.